**Keeping an existing break from failing a branch**

A break that is already on the branch for the next release should not fail a contributor's compatibility check. So in repositories that keep such a separate branch, a branch carrying its own commits is compared from the commit at which it diverged, in place of the usual `breaking-change-baseline` tag or `main`. A tag of the form `breaking-change-baseline-<name>` on one of the branch's own commits makes that commit the base. Both cases apply to the `detect-breaking-changes` CI job, as Anthropic's anthropic-sdk-rust CLAUDE.md describes it.